Tomas maintains a log-analysis utility and likes building his tools from source. He built Claude's command-line tool that way so he could sign in to the Claude API from his workstation, but his shell can't find the program afterward.

The `ant` CLI can be installed from source with `go install`, which requires Go 1.26.11 or later:

```bash
go install github.com/anthropics/anthropic-cli/v2/cmd/ant@latest
```

The symptom points to his `PATH`, the list of directories the shell searches for programs. `go install` places the binary in `$(go env GOPATH)/bin`, and that directory has to be on the list. If it isn't there already, Tomas adds it:

```bash
export PATH="$PATH:$(go env GOPATH)/bin"
```

Once the shell can locate `ant`, he signs in with `ant auth login`.